**Features of claude-code-security-review**

The claude-code-security-review GitHub Action lists six features in its README. AI-powered analysis uses Claude's reasoning (the default model is Opus 5.6) to detect vulnerabilities. Diff-aware scanning means that, for pull requests, only changed files are analyzed. PR comments with security findings are posted automatically. Contextual understanding goes beyond pattern matching to the semantics of the code. The action is language agnostic, working with any programming language. Finally, false positive filtering reduces noise so that attention goes to real vulnerabilities.